**Q: Don't I need to hit the left arrow twice to background a session?**

That was the behavior before Claude Code v2.1.196. Earlier versions required two presses of `←`, with a footer hint and a confirm. From v2.1.196, a single `←` press backgrounded a foreground session.

The session then appears as a row in agent view, the research-preview screen opened with `claude agents`, and keeps running without a terminal attached. From v2.1.199, backgrounding with either `←` or `/background` also carried the session's `/color` over to the new row. If you arrived in agent view by pressing `←`, pressing `Esc` returns you to that conversation.